**A hack-day build with nobody to approve logins**

It's a company hack day, and Rafael wants to show a guitar-lesson planner running in the browser interface of self-hosted Claude Managed Agents. The person who administers the identity provider is on leave, so he starts sketching a fake login service of his own.

He doesn't have to write one. The self-hosted Claude Managed Agents release includes a mock sign-in provider, used for trying the console on one machine. The console is the webpage that the server serves for creating agents and running sessions. The mock provider is the alternative to the administrator's full setup of single sign-on, HTTPS, and registering the console's address with an identity provider. Rafael opens the page at `localhost` or `127.0.0.1`, the only addresses where sign-in works over plain HTTP, and runs the demo on that machine.